**Checking a saved session's file under `~/.claude/projects`**

Resuming a saved session over SSH in Claude Desktop depends on the session's file, which is expected under `~/.claude/projects` on the host. Looking there to see whether the file exists, and then inspecting who owns it and what mode it has, is the fix when the selected session fails to resume with the message `That session's file is missing or didn't pass a safety check.`